A TypeScript service at a car-rental company validates every Claude Tag response against a closed list of allowed strings and throws on anything else. A reviewer asks whether that will hold up.

It won't, because the Claude Tag API, a beta for Claude Enterprise organizations, may add values to these fields at any time:

- `type` on a guest policy or a reply mode
- `type` on a setting's source or a Bundle target
- `type` on a credential's authentication or a domain entry's action
- `error.details.error_code` on an error

The validator should let an unfamiliar value through as a plain string, with a default branch after the known cases. Errors have a specific fallback: when `error_code` isn't one the service recognizes, it decides what to do from the response's HTTP status.